`AnthropicBeta` is the class in the Anthropic Java SDK that provides beta-flag constants for the Claude API. Its package is `com.anthropic.models.beta`. That prefix looks much like `com.anthropic.models.beta.messages`, but the longer package holds beta-endpoint types such as `BetaMessage` and `BetaStopReason`, while the flag constants are in the shorter one.

```java
import com.anthropic.models.beta.AnthropicBeta;
```